**Testing the JWT bearer grant before having a Claude organization**

Two parts of a connector's auto-connect support can be checked early in development with no Claude organization at all: the JWT bearer grant, through which an identity assertion is traded for an access token, and authorization server metadata discovery. A full run from a Claude Team or Enterprise organization follows later. The tool for the early checks of Enterprise Managed Auth is Okta's Cross App Access sandbox, found at https://xaa.dev.